`/v1/messages`, used with the `thinking` field, is the endpoint to which the data handling status of thinking applies. Thinking is Claude's reasoning before it answers. On that endpoint the feature is eligible for zero data retention, with restrictions for Covered Models, and it is HIPAA eligible, apart from thinking titles, the short status lines shown while Claude thinks. No other endpoint is listed as applicable for this status.